# Splitting a shared Terraform module by platform

A module author wants one codebase for the Anthropic Terraform provider that several teams can reuse. The types available on each cloud platform suggest three layers. Every `beta_` type named here calls a beta API.

## Layer 1: common to AWS and Google Cloud

Claude Platform on AWS and Claude Models on Google Cloud (Anthropic managed) both accept these Claude Managed Agents types:

- `anthropic_beta_agent` and `anthropic_beta_environment`
- `anthropic_beta_vault` and `anthropic_beta_vault_credential`
- `anthropic_skill` and `anthropic_beta_skill`
- `anthropic_beta_memory_store` and `anthropic_beta_memory`

They also share a set of types outside Managed Agents: `anthropic_workspace`, `anthropic_beta_workspace`, `anthropic_external_key`, `anthropic_telemetry_destination`, `anthropic_beta_telemetry_destination`, `anthropic_compliance_settings` and the `anthropic_models` data source.

## Layer 2: Google Cloud additions

Three types are listed for Google Cloud but not for Claude Platform on AWS, so keep them out of the common layer:

- `anthropic_beta_deployment`
- the `anthropic_rate_limits` data source
- the `anthropic_workspace_rate_limits` data source

## Layer 3: Amazon Bedrock

Claude Managed Agents on Amazon Bedrock is a separate platform from Claude Platform on AWS, with types of its own. It deserves a module of its own, built from three resources and their data sources.

| Type | Effect of `terraform destroy` | Deletion protection |
| --- | --- | --- |
| `anthropic_beta_bedrock_agent` | Archived permanently | Yes |
| `anthropic_beta_bedrock_memory_store` | Deleted | Yes |
| `anthropic_beta_bedrock_memory` | Deleted | Not listed |

Deletion protection means that the provider stops with an error instead of destroying or replacing the resource while `deletion_protection` is on. Label the module's inputs carefully too: on this platform, the provider block's `workspace_id` identifies an Amazon Bedrock project.